**Total newcomer here. Do I have to apply or wait for approval before I can send a pull request to the Model Context Protocol project?**

You can start right away. In the MCP contributor ladder defined by SEP-2148 (created 2026-01-15), the entry role is Contributor, and it covers anyone who contributes to MCP. Its timeline is listed as immediate, and it has no formal requirements.

A Contributor can submit issues, open pull requests (PRs) and participate in discussions. Further privileges come with later roles: GitHub organization membership and triage rights belong to Members, and merge rights belong to Maintainers. SEP-2148 has Final status, meaning it preserves the design as accepted and does not reflect later changes.